An uncle asks a shopping assistant for a birthday present for his niece. Months earlier it saved the fact that his nephew loves dinosaurs, and it holds nothing about the niece.

The `search-discovery` skill of the shopping agent in Anthropic's `anthropics/commerce-agents` repository lists three places to get a recipient's age, interests and the budget: the request, the profile the agent was given, or a recall result (a retrieved saved fact) about this recipient. A fact saved about a different person does not transfer, so the nephew's dinosaurs do not shape the niece's gift. When none of the three says who the recipient is, the agent has two permitted moves. It can ask the one question, or it can show a varied set and say that the recipient's tastes are unknown.